**Q: I already handle `error_during_execution` in my Claude Agent SDK loop. Do I need exception handling as well, or is that redundant?**

You need both. A single-shot `query()` throws in TypeScript, or raises in Python, after it yields an error result, so your subtype branch runs first and the exception follows. A failure to start or reach the Claude Code process yields no result message at all, which means the subtype branch never sees it.

```typescript
import { query } from "@anthropic-ai/claude-agent-sdk";

try {
  for await (const message of query({ prompt: "Process data" })) {
    if (message.type === "result" && message.subtype === "error_during_execution") {
      console.error("Execution failed");
    }
  }
} catch (error) {
  console.log(`Session ended with an error: ${error}`);
}
```

Python uses try/except around the `async for` loop. MCP servers that fail to connect don't cause this exception.